**Q: I'm pretty new to Claude Code, and a coworker mentioned a plugin for updating old code. I figured Anthropic's webinar on legacy code is just watching demos, with nothing about trying it on my own project. Am I wrong?**

That assumption is mistaken. Anthropic's on-demand webinar "Modernizing Legacy Code with Claude Code" does include live demos, but it also goes inside the code modernization plugin, which matches what your coworker described. The listed learning points include how the code modernization plugin works, how to install it, and how to run it on your own codebase. Anthropic's Applied AI and Claude Code teams say they will show viewers how to get started on their own code.